Task 5, Report Assembly, is the final step of the initiating-coverage skill in the equity-research plugin of Anthropic's GitHub repository anthropics/financial-services. It specifies a finished equity research report delivered as a DOCX file. The report runs 30-50 pages, with 30 as the minimum, and contains 10,000-15,000 words, with 10,000 as the minimum. It also embeds 25-35 charts as PNG or JPG images, includes 12-20 financial tables, and keeps page coverage at 60-80%.